**Is there a date that decides whether Bedrock or Vertex rejects edited thinking history?**

August 31, 2026. It matters when `prefix_mismatch_behavior` is unset and the model is not Claude Opus 5.6, Claude Sonnet 5.6, Claude Fable 5.2, Claude Mythos 5.2 or Claude Mythos 5.1. In that case, the preserved-thinking 400, returned when the conversation before a replayed `thinking` block has changed, applies to Bedrock and Vertex accounts and projects that first used Claude there on or after that date.

Accounts and projects from before the cutoff have no guarantee either way: they might or might not get the 400, and one successful request promises nothing about the next. Removing the history edits or setting the field explicitly takes the date out of the picture.